**Q: We read Managed Agents sessions from the Claude API today and are adding AWS and Google Cloud. Surely each cloud has its own beta and version header values?**

The documented Get Session requests show no such difference. For the Claude API, Claude Platform on AWS and Google Cloud (Anthropic managed), the examples of retrieving a Managed Agents session send an identical pair:

```
anthropic-version: 2026-10-21
anthropic-beta: managed-agents-2026-04-01
```

What changes between the three is the URL and the authentication. The Claude API example uses a bearer API key, the Claude Platform on AWS example signs the request with SigV4, and the Google Cloud example passes a bearer access token from `gcloud`. Get Session is a beta endpoint.